An inventory clerk keeps finding the same part spelled two ways, and some codes have lost their opening zeros. He wants each fix agreed once and written down along with who agreed to it.

The Claude for Manufacturing plugin's plant profile template has an `### Approved normalizations` table for this, with one row per rule and five columns. Its sample rule types are "format drift" and "leading zeros" (the approver and dates are examples):

```markdown
| Rule | Source spelling | Matches | Approved by | Date |
|---|---|---|---|---|
| format drift | `4471B` | `PN-4471-B` | J. Okafor | 2026-10-13 |
| leading zeros | `451` | `00451` | J. Okafor | 2026-10-13 |
```

These rules are not asked at onboarding. The `data-consolidate` skill writes a row each time the user says yes to a fix, and every later run, attended or overnight, applies these rules and only these.